**Q: Typo or intentional? A coworker's C# code lists Managed Agents session files with `client.Beta.Files` but downloads them with `client.Files`. I was going to make them match.**

Leave it alone, because the split is correct. Listing a session's files uses `client.Beta.Files.List` with `ScopeID` and `Betas`. Fetching each file uses `client.Files.Download`, which takes the file's ID. You then open the content with `ReadAsStream()` and write it out with `CopyToAsync`.

```csharp
var files = await client.Beta.Files.List(new() { ScopeID = session.ID, Betas = ["managed-agents-2026-04-01"] });
await foreach (var file in files.Paginate())
{
    if (file.Downloadable != true) continue;
    using var download = await client.Files.Download(file.ID);
    await using var target = File.Create(Path.Combine(outDir.FullName, file.ID));
    await (await download.ReadAsStream()).CopyToAsync(target);
}
```

Here `outDir` is the local directory that you created for the session's files.